**Q: Which models can advise Claude Sonnet 5.6? I assumed any Opus would do, and we have Claude Opus 4.8 configured.**

Claude Opus 4.8 won't work. The advisor tool, a beta feature of the Claude API, accepts a fixed set of advisor models when the request runs on Claude Sonnet 5.6:

- Claude Mythos 5.2, Claude Mythos 5.1 and Claude Mythos 5
- Claude Fable 5.2, Claude Fable 5.1 and Claude Fable 5
- Claude Opus 5.6, Claude Opus 5.5 and Claude Opus 5
- Claude Sonnet 5.6 itself

Naming an advisor outside this list makes the request fail with a 400 error. That covers Claude Opus 4.8, and Claude Sonnet 5.5 too. Change your advisor to one of the listed models when you migrate.